Claude's Support team handles refund requests from people who can't log in to the account tied to a payment, for example because they lost access to the email account used at sign-up. The user contacts Support from another email address and puts the address tied to the inaccessible account in cc. The user then writes back to cancel the paid plan and request a refund, so that the team can assist.